**Three levels of restriction for GitHub tools in Claude Desktop**

An admin of Claude Desktop on third-party inference can narrow the local GitHub connector, a bundled copy of github-mcp-server, at three levels in its `managedMcpServers` entry. The broadest level hides all write tools from Claude, and the field for it is `readOnly`. The middle level exposes only chosen tool groups, such as repositories and pull requests without the Actions tools, and that is the job of `toolsets`. The most specific level fixes the approval state of an individual tool, which is done in `toolPolicy`.